**I assumed `claude --continue` puts everything back as it was. My scheduled task returned, but the background Bash command and the monitor I had going are gone. Did something break?**

Nothing broke. When you resume a Claude Code session with `claude --resume` or `claude --continue`, background Bash commands and monitors that were running when the session ended aren't restarted. Tasks scheduled with the `CronCreate` tool are handled differently: they're restored, apart from cases such as expired recurring tasks and one-shot tasks whose time has passed.

If you still need the background command or the monitor, ask Claude to start it again in the resumed session.